Client certificates that break, or `POST` calls that are suddenly refused, can follow the addition of a host rule for a host that Claude's Claude Tag sandbox environment already allowed. The cause can be a default allow domain entry, whose scope is port 443 with the methods `GET`, `HEAD`, and `OPTIONS`. Any other method or port that Claude depends on has to be listed in the match fields of that entry. Only Claude Enterprise organizations can manage such entries through the beta Claude Tag API.